`budgetTokens` is the key that sets the extended thinking budget for older Claude models, those before the 4.6 generation, in the Anthropic PHP SDK. It is used together with `'type' => 'enabled'` in the `thinking:` argument. Two limits apply: the minimum budget is 1024, and the budget must be less than `maxTokens`. These arguments satisfy both:

```php
maxTokens: 16000,
thinking: ['type' => 'enabled', 'budgetTokens' => 1024],
```